Vaults, memory stores, GitHub and files can all be left out when you set up an agent to start sessions on a recurring basis in Claude Managed Agents. The agent configuration and the environment configuration cannot be omitted, because a run needs both to execute. If you do include `file` or `github_repository` resources, the environment has to be a cloud one. Adding a `schedule` (`Schedule` in C# and Go) to this session configuration is how a scheduled deployment, a beta feature, gets created.